**Decision guide: would a human view of this data be recorded?**

Five checks settle whether Access Transparency applies to a piece of Claude data. Access Transparency logs manual views of customer content by Anthropic reviewers. The checks assume that it is already on for the workspace in question.

1. **What kind of content is it?** Coverage starts from prompt and response content sent through the Claude Messages API or Claude Code sessions.

2. **Does zero data retention (ZDR) cover the API or feature?** Access Transparency covers the same APIs and features as ZDR, which are those marked ZDR eligible in the feature eligibility table of Anthropic's data retention guide. Whatever falls outside ZDR is also outside Access Transparency. The Files API, the Message Batches API and Anthropic-hosted stateful applications are examples.

3. **Which product produced it?** Only products and platforms listed as covered in Access Transparency's Surface eligibility table qualify. Claude for Enterprise and Claude Apps are excluded, meaning claude.ai Enterprise seats, Claude for Work, Cowork and Claude in Chrome. The consumer plans (Claude Free, Pro, Max and Ultra) are excluded too.

4. **Who operates the platform?** Amazon Bedrock and Claude Models on Google Cloud (Google managed) are partner-operated and not covered. For those, use the platform's own transparency controls.

5. **Where is the data stored?** On Claude Platform (the Claude API), data held in customer-owned storage has no Access Transparency record.

The checks narrow one another, so failing any one of them is enough to put the data out of scope. A request sent with the Message Batches API fails the second check even though it carries prompts and responses. A conversation in Cowork fails the third.